**Q: I leave `application_type` out of my MCP client's dynamic registration request because I figured it's optional and some servers won't understand it. Fine?**

Leaving it out breaks a requirement. In the Model Context Protocol (MCP) specification, revision `2026-07-28`, MCP clients MUST specify an appropriate `application_type` during Dynamic Client Registration.

The reason is the default. Under OpenID Connect (OIDC), an omitted `application_type` is treated as `"web"`, which can conflict with native-style redirect URIs. Your worry about other servers does not apply, because non-OIDC authorization servers safely ignore the parameter. A desktop app or CLI tool, for example, SHOULD send `application_type: "native"`.

Dynamic Client Registration is deprecated as of protocol version `2026-07-28` and remains for backwards compatibility, but the requirement applies whenever your client uses it.